**Organization settings > Claude Science** is where an Owner of a Team or Enterprise organization sets up Claude Science, the beta scientific research tools in Claude, once it is available for that organization. The Owner selects **Set up** and follows the steps. After set-up, each member goes to claude.ai/science and selects **Turn on Claude Science**, unless an Owner installed it for them.